**Reference card: where the Anthropic SDK languages differ**

The Anthropic SDKs share one middleware model, in which your code runs around each request, but three details change with the language.

**Replacing the HTTP client.** The replacement is supplied when the client is created.

| SDK | Setting |
| --- | --- |
| Python | `http_client` |
| TypeScript | `fetch` |
| C# | `HttpClient` |
| Go | `option.WithHTTPClient()` |
| Java | `ClientOptions.builder().httpClient()` |
| PHP | `requestOptions: ['transporter' => $httpClient]` |

Ruby is absent from the table because it does not offer this replacement at client creation. There, `Anthropic::Client.new` takes a `proxy` option.

**Reaching refusal fallback.** The built-in refusal-fallback middleware, once registered, resends a request declined with `stop_reason: "refusal"` to a fallback model, although a streaming request can receive the refusal with no resend. It acts on beta messages calls. Java developers write `client.beta().messages()`, PHP developers write `$client->beta->messages`, and Go and C# developers capitalize the path as `client.Beta.Messages`. The remaining SDKs use `client.beta.messages`.

**Adding middleware to a single request.** Most SDKs append the extra middleware behind the client's, which leaves the client's middleware on the outside. A client-level logger thus wraps a timer added for one call. C# works differently: the request receives a whole new list of handlers, and the sequence of that list decides the execution order. A C# developer who wants the same result lists the logging handler first and the timing handler second.